**Granting a Google Cloud role to just one agent**

Suppose only one Slack channel's Claude Tag agent should hold a role on a Google Cloud resource, and the connection uses no service account. The role then goes on that resource, granted straight to the federated identity, with a member that identifies the agent. Take the agent's complete subject, `wimse://identity.anthropic.com/org/<your organization ID>/agent/<agent ID>`, leave it unescaped, and place it after `/subject/` in the workload identity pool's path. The result is a `principal://` member such as this one:

```text
principal://iam.googleapis.com/projects/123456789/locations/global/workloadIdentityPools/claude/subject/wimse://identity.anthropic.com/org/<your organization ID>/agent/<agent ID>
```